A developer who would like to run a complete example of reducing Claude API spend, from start to finish, can use one that Anthropic publishes. It works through the same cost-optimization process that `/claude-api cost-optimize` follows, in runnable form. The example is the cookbook "Cost optimization on the Claude API", available at `https://platform.claude.com/cookbook/cost-optimization-cost-optimization`.